**Agent-loop levers ruled out**

Background compaction, subagents and programmatic tool calling were all ruled out for the example agent in the Claude Cookbook's latency optimization guide for the Claude API (November 2, 2026). Background compaction, which compacts the conversation so that no turn waits on it, had nothing to do, because each task was one short conversation that stayed below a compaction threshold. Subagents take on independent work, but these tasks were a few lookups in a row. Programmatic tool calling was set aside because tasks took few calls and those calls returned small results.